**No SDK, Ruby, Claude API. One-liner to get my current trace context onto the outgoing request?**

Use the TraceContext propagator from OpenTelemetry and give it the request's headers:

```ruby
OpenTelemetry::Trace::Propagation::TraceContext.text_map_propagator.inject(headers)
```

The `inject` call writes the active span's trace context into `headers`, the headers you send with the Claude API request. The trace context is the information that identifies your span, and sending it connects the API spans to your own trace. Because the context comes from the active span, run the line while the span you want to connect is active.

This step is for requests made over raw HTTP or through another client. Code that uses the Anthropic Ruby SDK links up differently: it calls the SDK from inside one of the application's spans.